**Q: So the weekly handoff Claude writes in the On-Call Kit is basically a recap of last week's events, right?**

No, a recap alone falls short. The `handoff` skill in Anthropic's On-Call Kit says the document must arrive as work the incoming on-call can start, and it states that "Here's what happened" without "start here" is a diary, not a handoff.

The reasoning is that the incoming person missed everything, so this one document is their entire week's context. For that reason the skill applies the standing rules in the kit's `CLAUDE.md` file and singles out rules 10 and 11: write for a fresh reader, and lead with what to do.